A front-end designer named Tomas has made his own color scheme for Claude Code and keeps adjusting it. While browsing the theme picker dialog, he wants a fast way to change the scheme he has highlighted, and he also wants to turn the coloring of code on and off.

Both jobs have shortcuts in the `ThemePicker` keybinding context, the set of bindings that applies in the theme picker dialog. It holds two actions:

- `theme:editCustom`, bound to Ctrl+E by default, edits the highlighted custom theme.
- `theme:toggleSyntaxHighlighting`, bound to Ctrl+T by default, toggles syntax highlighting.

Tomas highlights his custom theme and presses Ctrl+E to edit it, or presses Ctrl+T to flip highlighting. To move either action to another key, he adds a block with `"context": "ThemePicker"` to `~/.claude/keybindings.json`, which the `/keybindings` command creates or opens.